**Expose an API: adding a Claude connector's MCP server URL**

**Expose an API** is the place in a Microsoft Entra API app registration where the MCP server URL for a Claude connector is added, as an additional Application ID URI. The value must match the server URL exactly, including its path, and must have no trailing slash. For a server at `https://your-server.example.com/mcp`, that full string is the entry. Entra compares it with the OAuth `resource` value that Claude sends on the token request.